`Delete` exists on both `client.Beta.Sessions` and `client.Beta.Environments` in the Anthropic Go SDK, and the two methods remove different Claude Managed Agents (beta) objects. The one on `Sessions` takes a session ID with `anthropic.BetaSessionDeleteParams{}` and deletes that session. The one on `Environments` takes an environment ID with `anthropic.BetaEnvironmentDeleteParams{}` and works only if no sessions reference that environment.

```go
_, err = client.Beta.Sessions.Delete(ctx, session.ID, anthropic.BetaSessionDeleteParams{})
if err != nil {
    panic(err)
}
```